Porting a hand-written browser agent for Claude from Python to TypeScript changes how the driver enters the request. This applies to the beta browser toolset of the Anthropic SDKs when you call `client.beta.messages.create` yourself instead of using the tool runner. The Python version places the driver object, an instance of your `BetaAbstractBrowserToolset20260801` subclass, straight into the list. The TypeScript version needs one extra method call on the driver, `toJSON()`.

```python
tools=[browser]
```

```typescript
tools: [browser.toJSON()]
```